The `/usage` dialog in the Claude Code terminal counts Claude Code's own auto mode classifier requests under the `Usage by model` label. Look for the row of the classifier's model, which is Claude Sonnet 5 by default. That row also includes any other usage of the same model. This holds on v2.1.326 and later with credentials such as an API key, cloud account, or Enterprise `/login` sign-in.